**Q: TestDino MCP audit tools: which one gets used?**

That depends on what the TestDino MCP server exposes. Its current audit tools are a split pair, `get_audit_report` and `submit_audit_report`. The legacy option is a single tool, `test_audit`, which takes an `action` parameter. The `testdino-audit` skill in the TestDino plugin sets the order of preference for Claude: when the two split tools are available, prefer them, and when `test_audit` is the only audit tool available, use it instead. One more rule applies in either case, in the skill's words: "Do not invent a tool that is not in the available tool list."